Error handling for a message thread (the Claude Messages API beta that briefly holds a conversation server-side) centers on one failure: HTTP 404 with the code `thread_not_found`. No expiry timer is needed. Send the continue request, and when that error comes back, issue a new create request with the full conversation including the new messages, plus `system` and `tools`. Subsequent turns continue from the new response's `id`. In this Python SDK replay, `full_conversation` is your own saved list of messages:

```python
replayed = client.beta.messages.create(
    model="claude-opus-5-6",
    max_tokens=1024,
    system="You help users plan home repairs.",
    messages=full_conversation,
    thread={"type": "create"},
    betas=["message-threads-2026-08-12"],
)
# next turn: thread={"type": "continue", "previous_message_id": replayed.id}
```